**A skill's hook is missing from the hook list in Claude Code**

A hook written in a skill's frontmatter can be absent from Claude Code's hook list simply because the skill hasn't been used yet in the current session. Trigger the skill, either directly or by asking Claude to do it, and check the list a second time. Continued absence points elsewhere: the frontmatter may have failed to parse, or a limit on skill hooks may apply. The list in question is the one that the `/hooks` command opens.